**Minimal OIDC Discovery Provider config for federating SPIRE with Anthropic?**

For Workload Identity Federation with the Claude API in `discovery` mode, SPIRE's OIDC Discovery Provider serves the discovery document and the JSON Web Key Set (JWKS) over HTTPS. These are the settings relevant to Anthropic in `oidc-discovery-provider.conf`:

```text
domains = ["oidc-discovery.prod.example.com"]

server_api {
    address = "unix:///run/spire/sockets/private/api.sock"
}

acme {
    email        = "platform@example.com"
    tos_accepted = true
}
```

The entry under `domains` must be the same hostname used in SPIRE Server's `jwt_issuer`. The `server_api` block points at SPIRE Server's API socket, which the provider has to be able to reach. The `acme` block uses the provider's built-in ACME support to terminate TLS. Your other option is a load balancer in front of the provider that terminates TLS.